Managed Agents cloud sandboxes on Claude Platform carry beta status regardless of the model behind the agent. These sandboxes are the fresh Linux containers that sessions receive when they reference a `type: cloud` environment. An agent on `claude-opus-5-6`, one on `claude-sonnet-5-6` and one on `claude-haiku-5-5` all run in sandboxes with the same status, because the beta label applies on every model.